**Q: So I deleted an external key config through the Claude API, and the response object has both `id` and `external_key_id`. I'm guessing they match and that `external_key_id` is the one to build on. Have I got that right?**

You have. In the `ExternalKeyDeleteResponse` object, which the Claude API returns from `DELETE /v1/organizations/external_keys/{external_key_id}` (one of its beta organization endpoints), both fields are strings holding the ID of the deleted External Key. The `id` field is deprecated in favor of `external_key_id`, and `id` always has the same value as `external_key_id`. Code that currently reads `id` can switch to `external_key_id` and will get an identical value.